**We work through the Claude API and want recurring repo reviews hosted for us. Don't we still have to run our own scheduler to kick off each session?**

Not with Managed Agents. It is the option for managed hosting configured through the Claude API, and it hosts both the agent loop and its workspace. A scheduled deployment starts a session on a cron cadence that you set, which replaces the scheduler you would run for a self-hosted Claude Agent SDK reviewer.

As of the Claude Cookbook recipe "Build a scheduled repository reviewer" (August 26, 2026), Managed Agents was in beta. Also note that the repository under review enters the hosted session workspace.